**Picking test documents for entity resolution**

Entity resolution, the step that merges different names for the same thing, can only be exercised on documents that overlap and disagree about naming. Short texts also keep token costs down. Six Wikipedia summaries on the Apollo program, fetched from the Wikipedia REST API, meet both needs, which is why Anthropic's Claude Cookbook guide "Knowledge graph construction with Claude" uses them. For production use, full documents would be split into chunks, and nothing in the extraction logic would change.